The Earnings Reviewer plugin in the Claude marketplace lists its contents under the heading "What's included," in two groups. The first group holds six skills: audit-xls, earnings-analysis, earnings-preview, model-update, morning-note and xlsx-author. The second group has one entry, a component named earnings-reviewer, which shares the plugin's name and processes an earnings event end to end.